A Claude Code plugin meant for production distribution, a tool for team collaboration, a plugin that has to enforce consistency, and a complex workflow with multiple entry points all share one recommended structure. For these situations, the plugin-structure skill in Anthropic's plugin-dev plugin (repository anthropics/claude-plugins-official) advises bringing commands, agents, skills and hooks together in a single plugin. It demonstrates that arrangement with the example `code-quality` plugin, in the document titled "Standard Plugin Example".